**No 5-series model required**

A project that runs on a Claude 4-series model may already be able to have Claude work through a problem ahead of its reply. That holds if the model ID is `claude-haiku-4-5-20251001`, `claude-sonnet-4-6`, `claude-opus-4-5-20251101`, `claude-opus-4-6`, `claude-opus-4-7` or `claude-opus-4-8`. These are the 4-series models that support thinking, the Claude Platform feature for reasoning that is kept apart from the answer.